**Getting inputs into a sandbox and results out of it**

To give an agent a file to work on in its sandbox, attach the file as a session resource. A self-hosted Claude Managed Agents server with file copying on places it, read-only, under `/mnt/session/uploads`. For the return trip, the agent has to write its results somewhere clients can download them, and the server tells it where that is: `/mnt/session/outputs`. Both directions are part of the Files API, a preview feature on self-hosted servers.